An esports league's platform lead wants to tell management that every bundle of instructions its staff give Claude is now checked for malware automatically. The league is on Claude Enterprise with **Plugin security scanning** on, and the bundles are custom Agent Skills. The claim overreaches, because the scanning leaves three areas uncovered.

First, it doesn't cover the Claude API: Skills uploaded through the Skills API (`/v1/skills`), Claude Console uploads included, get no scan. Second, any Skill that was already in the organization before the setting went on is outside it. Third, it doesn't apply to organizations with certain data handling configurations, such as zero data retention (ZDR), HIPAA readiness, or customer-managed encryption keys (CMEK).

The accurate statement is narrower: Skills that members upload or edit in claude.ai or Claude Cowork after activation are scanned. For the league's API-backed bracket bot, the controls are the manual review checklist and version pinning.